# Document Stores in Claude for Financial Advisors

Claude for Financial Advisors is a plugin from Anthropic that gives financial advisors ready-to-run workflows for Claude Cowork. Its skills are plain instructions written in Markdown and JSON, and the plugin holds no client data. When an advisor runs a skill, Claude pulls what it needs from third-party systems that the firm already uses, reached through third-party connectors.

One kind of system is the document store, the service in which a firm keeps its files. The file `partials/connectors/storage-examples.md` names four examples, and the plugin ships a connector for each:

- Google Drive
- Box
- Dropbox
- Microsoft 365

The four are examples, and the list expresses no preference among them. Any one of them can serve as the firm's document store, so a firm on Microsoft 365 stands on the same footing as a firm on Google Drive.

## Existing versus connected

The same file separates two questions. The first is which stores exist, and the list answers it. The second is which stores are connected in the current session, and the list never answers that one. In the file's words, "Whether a store is connected in this session is settled only by looking for its tools."

The instruction to Claude that follows from this covers both possible answers. Claude should never report a store as connected because its name appears on the list, and Claude should never report a store as not connected on that basis either. Box being one of the four names shows that the plugin ships a Box connector, while Box's status in a given session is found by looking for Box's tools.

The plugin's README describes the project as a reference implementation that is not actively maintained or monitored and is provided AS IS, without warranty.